# How to move a Claude API request from extended to adaptive thinking

Extended thinking is the mode where you choose a thinking budget with `thinking: {type: "enabled", budget_tokens: N}`. Adaptive thinking lets Claude determine how much reasoning a request needs, and it reliably performs better in Anthropic's evaluations.

This Python SDK request is the starting point, with a manual budget on Claude Opus 4.6:

```python
client = anthropic.Anthropic()

client.messages.create(
    model="claude-opus-4-6",
    max_tokens=16000,
    thinking={"type": "enabled", "budget_tokens": 10000},
    messages=[{"role": "user", "content": "..."}],
)
```

1. Change `thinking` to `{type: "adaptive"}` and delete `budget_tokens`. If the target model has thinking always on or on by default, leaving out the field is also an option.
2. Add `output_config.effort`, which now controls thinking depth. The old budget number should not be translated into a level. Begin with the recommended effort levels and compare levels on your own evaluations.
3. Check that `max_tokens` has room for the thinking and the response text together. A response ending in `stop_reason: "max_tokens"` calls for a higher limit or a lower effort level.

The result below also switches to the latest Opus model, and `high` serves only as an example level:

```python
client = anthropic.Anthropic()

client.messages.create(
    model="claude-opus-5-6",
    max_tokens=16000,
    thinking={"type": "adaptive"},
    output_config={"effort": "high"},
    messages=[{"role": "user", "content": "..."}],
)
```

Other SDKs spell the names differently. Java and PHP use `outputConfig.effort` and `maxTokens`, while C# and Go use `Thinking`, `OutputConfig.Effort`, and `MaxTokens`.